The servers behind a language school's lesson-booking system sit in a rented rack, not in a cloud. Their administrator already runs SPIFFE there, yet assumes that automated tunnel provisioning is reserved for cloud machines.

For MCP tunnels on Claude Platform (research preview), the deciding question is whether the host has an OIDC identity provider. A cloud VM metadata server is one example and SPIFFE is another, so her rack qualifies.

A host has two ways to authenticate to the Tunnels API. Programmatic access, the recommended one, lets the setup component authenticate through Workload Identity Federation, and it depends on that identity provider. Manual provisioning skips programmatic access and always begins with a tunnel created in the Claude Console. She picks programmatic access for the SPIFFE hosts and records the federation rule ID (`fdrl_...`) and organization ID. Any machine lacking an OIDC provider follows the flow without programmatic access.